A game studio's chat-moderation worker reads its identity token from a file that a helper process rewrites once an hour. The worker starts fine, then loses Claude API access at its first renewal. It also fails after a quick restart.

The worker uses Workload Identity Federation, in which the Anthropic SDK exchanges a JWT for a short-lived Anthropic token. JWTs with a `jti` claim are single-use by default, and the SDK rereads `ANTHROPIC_IDENTITY_TOKEN_FILE` on each exchange. The file must therefore hold a new token before every refresh. Rereading an unrotated token fails with `jti_reused`, and so does a restarted process presenting a token it already exchanged.

Rotating the file's token well within the minted Anthropic token's lifetime keeps it ahead of the refresh schedule. If the minted token lasts 600 seconds, the SDK first tries to refresh 120 seconds before expiry, so an hourly rewrite is far too slow.